The quote-build skill, part of the Claude for Manufacturing plugin, checks a promised delivery date against real shop load before committing to it, and it reads that load from a planning export. When no planning export is available, the check cannot run. The skill then quotes a stated lead time and attaches the explicit caveat "not checked against shop load".